**Tired of sending the same diagram again?**

An architecture diagram that comes up in ten different sessions only needs to be uploaded once, after which each message can cite its ID. The same feature covers an agent that must read a document, and an agent that must process files in its sandbox and hand the results back. On a self-hosted Claude Managed Agents server, all of these needs point to the Files API, which is in preview and stays off until the server has a file store.